Three months after putting Claude into the build pipeline, a delivery manager is asked whether it was worth it, and he has no budget for new measurement tooling. Anthropic's AI-native SDLC playbook gives its CI/CD integration and deployment play two measures, both drawn from systems the team already runs.

The leading indicator is the share of pipeline failures triaged without paging a human. It comes from the CI/CD pipeline logs, and it tracks the play's starting point, in which `claude -p` handles read-only judgment steps such as triaging a failed build. The lagging indicator is the set of DevOps Research and Assessment (DORA) measures, which the playbook notes the CI system and deployment tooling already emit. He can report the first from the logs and the second from his existing tooling.